Suppose a Tres Finance organization runs in `by_asset` cost basis mode while its inventory accounts are named after wallets. Switching the cost basis strategy to fit the existing chart of accounts (CoA) is the cleanest fix and leaves the CoA untouched. Staying in the current mode is possible too, either by adding new matching accounts (the standard route, though it alters the CoA) or by writing non-standard conditions (functional but misaligned). Claude lays out all three choices for the user under Step 2 of the TRES Finance plugin's `tres-erp-rule-suggestions` skill.